The `approved` status on a spend limit increase request in the Claude Enterprise Spend Limits API means the request was resolved with approval. That can happen in three ways: an admin approved it explicitly, another admin action raised the member's spend limit, or Anthropic support raised a spend limit on the organization's behalf. The `denied` status means an admin declined. A denial does not stop an admin from raising that member's spend limit directly at any time.